Once a fix run of the Claude Security plugin for Claude Code is over, the `patches/` folder of products is all that it leaves. The intermediate material is gone: the `scratch-F<n>` workspaces, then the `patch-<ts>` directory that held `patches.json`, the raw diffs and the prepared `findings/`. The parent `.claude-security-run/` directory disappears too, but only when it has nothing else in it. This final cleanup of the working ground is the last step of `patch_artifacts.py`.